A scheduled alert in Zoom Team Chat can be sent either as a user or as a bot, and each sender has its own API. Sending as a user goes through the Team Chat API, while sending as a bot goes through the Chatbot API. These are the two common approaches described in the scheduled alerts example of the team-chat skill, part of the partner-built Zoom plugin for Claude that is kept in the knowledge-work-plugins repository Anthropic publishes on GitHub.